INC-2002, a fictional test fixture in Anthropic's oncall-kit repository, models how a responder triages a CI failure-rate alert. After `ci-failure-rate` fires, the invented responder acknowledges it and scopes the failure rate by pipeline over 6 hours against yesterday with this query:

```
sum(ci.test.failures) by (pipeline)
```

Next she checks the releases feed and merges to `ci/` paths in the last 2 hours, then reads one full failure log rather than just the summary. She states the root cause (a runner image update broke an env var), pins the previous image as the fix, and resolves at +41m, once metrics are back to baseline.